December is the busiest month for a gift-recommendation site, and the team freezes its code in mid-November. The product manager asks a simple question: will everything the site depends on still be running through the holidays? The site's requests go to the Claude API with the model ID `claude-sonnet-4-5-20250929`.

For that dependency, the schedule says no. On September 30, 2026, Anthropic announced the deprecation of Claude Sonnet 4.5, the model behind that ID, and scheduled its retirement on the Claude API for November 30, 2026. The date falls after the freeze and just before the rush.

The same announcement recommended migrating to Claude Sonnet 5.5, whose ID is `claude-sonnet-5-5` and which had launched on the Claude API on September 28, 2026. The team should change the model ID and test the recommendations before freezing the code.